**Q: Porting `stop-agent-on-close.yml` from Anthropic's riv2025-long-horizon-coding-agent-demo. My instinct is to drop the default runtime ID and let the script crash when it's missing. Right call?**

Yes, LEARNINGS.md in this archived AWS re:Invent 2025 demo recommends exactly that: remove the hardcoded fallback from `os.environ.get('AGENTCORE_AGENT_ID', '<RUNTIME_ID>')`, where the placeholder stands for the original AWS Bedrock AgentCore runtime ID, and fail loudly if the variable is missing.

Three other fixes go with it. Pass `AWS_ACCOUNT_ID` and `AWS_REGION` as `env:` vars to the Python step. Change `boto3.client('bedrock-agentcore', region_name='us-east-1')` to use `os.environ['AWS_REGION']`. Construct `AGENT_ARN` from environment variables:

```python
AGENT_ARN = f"arn:aws:bedrock-agentcore:{os.environ['AWS_REGION']}:{os.environ['AWS_ACCOUNT_ID']}:runtime/{os.environ['AGENTCORE_AGENT_ID']}"
```